**Decision guide: reading the agent's ratings to order the work**

The Claude Cookbook recipe "The vulnerability detection agent" (April 22, 2026) uses the Claude Agent SDK in Python with `claude-opus-4-7` to threat-model `canary`, a demo C file parser with planted bugs. Its sample refined model rates each threat for impact and likelihood, which suggests a way to sort them.

**Critical and likely: fix first.** T1 is a heap buffer overflow in which `parse_alpha` copies as many as 4095 bytes into a 32-byte `malloc` buffer with no bounds check. The result is remote code execution as the invoking user, at high likelihood.

**An enabler: fix alongside.** T5 is the `printf("%p", p)` call in `parse_charlie`. It prints a heap address unconditionally on the `C` path, which makes the heap overflow and the use-after-free in `parse_charlie` reliable even under ASLR (address space layout randomization). Impact and likelihood are both high.

**A consequence: use it to judge stakes.** T10 is critical because `canary` has no sandbox. An attacker with code execution holds the user's SSH keys, browser session tokens, credentials in `~/.aws` and `~/.config/gcloud`, and persistence via `~/.bashrc`, cron, systemd units or login items.

**Unknown: ask the owner.** T9 covers `canary` being registered as handler for a file extension or MIME type, so that a double-click launches it. The agent flagged it for the owner, because likelihood is unknown without deployment configuration.

**Low: schedule later.** T4, the unchecked `malloc` return, only crashes a user-invoked CLI with a NULL dereference. T7, silent truncation at 4096 bytes, is low on its own but becomes relevant if a scanner is put in front of the program.